**After I log in to our Claude apps gateway, do my `claude -p` scripts and Agent SDK programs need their own credentials?**

They don't, provided they start after you signed in and read the same stored credentials. Claude Code sessions that meet both conditions use the gateway session, and that includes `claude -p` runs and Agent SDK sessions. Claude Code applies the gateway policy to each of them.

Watch the scope of the credential store: credentials are kept per operating system account and per `CLAUDE_CONFIG_DIR` directory. A script running under another OS account, or with a different `CLAUDE_CONFIG_DIR`, is not reading the credentials your sign-in stored.